Third-party content in the reference agents of anthropics/commerce-agents is wrapped in a label, and a notice that goes with the label is placed once in the static prompt, free of untrusted text. Neither is built per request: both are constants, one set for each role. The shopping agent keeps its set in `shopping_agent/fencing.py` under the name `STOREFRONT_FENCE`, and the merchant agent keeps its own in `merchant_agent/fencing.py` as `MERCHANT_FENCE`.